A board game publisher on Azure is building a rules helper that sends the same thick rulebook with every player question. Questions come in quick bursts on game nights and slowly at other times. The developer wants to know whether going through Azure means losing the ability to reuse that repeated text.

It did not. When Claude in Microsoft Foundry launched for Azure customers on November 18, 2025, prompt caching was accessible in both forms, 5-minute and 1-hour, so the developer had both durations to weigh against the traffic pattern.

The launch list of Messages API features also named:

- extended thinking, for tricky rule interactions
- PDF support, for the rulebook
- the Files API
- Agent Skills
- tool use, for looking up card data

Billing went through Azure, and authentication used OAuth.